**Working with recruiting data from Claude**

Sourcing candidates, starting outreach and querying conversations are recruiting tasks that one Claude marketplace entry says can be done with Claude. The same entry covers searching a user's recruiting data, analyzing it and extracting insights from it. The plugin behind these claims is Metaview, whose description opens with the words "Bring Metaview's hiring intelligence into Claude."